**Q: Writing a parser for `files.json` in Compliance API Artifact ZIPs. What top-level fields should I expect? `version_id` came back null and I'm worried it's a bug.**

A null `version_id` is correct. In a ZIP archive of an Artifact version's files from the Download Code Artifact Content endpoint, the `files.json` index includes these fields:

- `artifact_id` is the Artifact ID, as in the request.
- `version_id` is null.
- `title` is the title of the version in the archive, or that version's ID when no title is kept.
- `created_at` is when the version was published (RFC 3339, UTC), or null when that is not known.
- `files` has one entry for each file under `files/`.
- `omitted_files` lists the version's files left out of the archive.

Your parser should accept null for `created_at` too.